**Q: Sidebar order in the algorithmic-art viewer is Seed, Parameters, Colors, Actions, yes?**

Yes, that is the order the algorithmic-art skill in the anthropics/skills repository gives Claude for the HTML artifact's sidebar. Seed comes first and is fixed, so it appears exactly as shown. Parameters follows and is variable, built for the specific art. Colors is third, both optional and variable. Actions closes the sidebar and is fixed, with Regenerate, Reset and Download PNG buttons. The skill also requires working controls: the seed controls (prev, next, random, jump and display) and the Regenerate, Reset and Download buttons must all work.